Enterprise Frontier Safeguards, abbreviated EFS, reaches Amazon Bedrock customers as a beta, and AWS is the party they deal with to start using it. An organization obtains access from AWS and then performs the setup through AWS as well. The Claude Console is the wrong place for both tasks when the platform is Amazon Bedrock, since neither the access step nor the setup step happens there.